**Q: I pasted the session ID from my claude.ai/code URL into a search of our self-hosted runner's log to find the auto mode check, and nothing matched. Wrong ID?**

The prefix differs. Take the ID from the session's claude.ai/code URL and replace its `session_` prefix with `cse_`, then look for that session's `auto mode server check` lines. They report whether auto mode's server-side classifier review reached the session. A positive line looks like this:

```text
[runner:session] <session-id> auto mode server check, as the session reports it: on
```

If each matching line for the session ends in `on`, the session reports that the review reached it. The line's wording can change in any release. The check requires Claude Code v2.1.341 or later on the runner and in the session, in a self-hosted environment (public beta, Team and Enterprise plans).